Exhibitors at a trade show each receive a long PDF handbook about stand setup, and the event's portal should display a brief overview of it. The Go developer's first idea is to scrape the text out with a separate tool and paste it into a prompt.

The Claude API takes the PDF itself as a document block. With the Anthropic Go SDK, the bytes are encoded by `base64.StdEncoding.EncodeToString`, and the string is wrapped in `anthropic.Base64PDFSourceParam` inside `anthropic.NewDocumentBlock`. That block and the instruction share one user message:

```go
b64 := base64.StdEncoding.EncodeToString(pdfBytes)

msg := anthropic.NewUserMessage(
    anthropic.NewDocumentBlock(anthropic.Base64PDFSourceParam{Data: b64}),
    anthropic.NewTextBlock("Summarize this document"),
)

response, err := client.Messages.New(context.Background(), anthropic.MessageNewParams{
    Model:     "claude-opus-5-6",
    MaxTokens: 16000,
    Messages:  []anthropic.MessageParam{msg},
})
```

The portal reads the overview from the `anthropic.TextBlock` entries in `response.Content`.